`json_object` and `text` are two `response_format` values that Claude's OpenAI SDK compatibility layer rejects, each with a 400 error. That layer lets OpenAI SDK code call the Claude API, and it accepts exactly one form of the field: `json_schema` with `strict: true`. Every other value fails in the same way. A schema sent in the accepted form is also subject to the JSON Schema limitations of structured outputs, the Claude API's feature for enforcing a schema.